The TypeScript backstop for hung MCP calls belongs to the MCP SDK. Consider a Claude Managed Agents (beta) self-hosted worker, built with the TypeScript SDK, that wraps an MCP server with no timeout set on its MCP client. When a call to that server hangs, the limit that converts it into an error tool result is the MCP SDK's default request timeout, which fires after about a minute. The worker's tool call limit, which plays this fallback role in Python and Go, is not the backstop in TypeScript.